`multiagent: { type: "multiagent_20261001", workflows: { type: "enabled" } }` is the TypeScript property that switches on dynamic workflows (agent-written programs that run many agents in phases) for a Claude Managed Agents (beta) agent. It sits beside `name`, `model`, `system` and `tools` in the object passed to `client.beta.agents.create`. The type is unavailable on Amazon Bedrock.

```typescript
const agent = await client.beta.agents.create({
  name: "Contract Reviewer",
  model: "claude-opus-5-6",
  system: "You review contracts. When you're asked to review more than a few contracts, start a workflow run that reads them in parallel and combines the findings. Review one or two contracts yourself, without a run.",
  tools: [{
    type: "agent_toolset_20260401",
    default_config: { permission_policy: { type: "auto" } },
    configs: [{ name: "web_fetch", enabled: false }, { name: "web_search", enabled: false }],
  }],
  multiagent: { type: "multiagent_20261001", workflows: { type: "enabled" } },
});
```